The director of a small charity has to tell her board, in two sentences, what she hopes an AI tool would do for an overstretched head office. She is looking for how a peer organization put it.

Devan Seamans, Head of Marketing and Technology at YMCA South Australia, stated the aim in the organization's Claude case study. "We needed a way to multiply output," Seamans said. "Our goal was to reduce time on repeatable, structured work so the team could focus on strategy and relationships." The reason was capacity: a small corporate services team supports a 65-site network and must produce communications, operational documentation, tender submissions and stakeholder reports. The case study reports that key users went on to save 10–15 hours per week.